**Decision guide: a product that people outside your company use, and Enterprise Frontier Safeguards**

Enterprise Frontier Safeguards (EFS), an Anthropic program in beta, is limited to an organization's internal use. The exception is a company that Anthropic has approved to offer EFS to its customers. Having an external product built on Claude does not stop a company from applying, but it does affect what the application covers. Three questions sort out the cases.

**Do people outside the company use a product that you built on Claude?**
If they do not, only your internal use is in question, and the application covers it. If they do, the application still covers your internal use, and the product needs the next question.

**Do those people prompt the model and receive open-ended responses?**
A product where they do is called a promptable offering. If the answer is no, the product is not a promptable offering, and your EFS application covers it. You set up EFS for it with one user profile for your whole application.

If the answer is yes, the product is a promptable offering and your EFS application leaves it out. Continue to the last question.

**Does Anthropic let your company check customer eligibility itself?**
When Anthropic has not given that permission, each of your customers has to apply individually. A customer can apply for EFS or apply for Legacy zero data retention (Legacy ZDR). When Anthropic has given it, that requirement for each customer to apply is lifted.